**Q: Mythos 5.1 refuses disabled thinking. Would dropping effort to `low` get it through?**

It wouldn't. On Mythos 5/5.1/5.2 and Fable 5/5.1/5.2, the Claude API answers an explicit `thinking: {type: "disabled"}` with a 400 at any effort level, so no effort setting makes that field valid. Take the `thinking` param out of the request entirely.

If you carried the setting over from older code, the mismatch is understandable: Opus 4.8 and Opus 4.7 both accept `{type: "disabled"}`. When one codebase targets both groups, make the field conditional on the model, so that it is sent to Opus 4.8 or 4.7 and never to a Fable or Mythos model.